Omitting `session_thread_id` from a `user.interrupt` event gives it the widest reach in a multiagent Claude Managed Agents session: every non-archived thread is interrupted, and the primary thread is one of them. The bare form is not a primary-only stop. Supplying `session_thread_id` narrows the interrupt to the single thread it identifies, as in this TypeScript SDK call:

```ts
await client.beta.sessions.events.send(sessionId, {
  events: [{ type: 'user.interrupt', session_thread_id: threadId }],
});
```

Sessions that use dynamic workflows have their own rules for how an interrupt affects open runs.